# How to upgrade `@zoom/appssdk`

These steps follow the migration checklist in the zoom-apps-sdk skill of the partner-built Zoom plugin (GitHub repository anthropics/knowledge-work-plugins). They apply to a Zoom App built on the Zoom Apps SDK, which NPM publishes as `@zoom/appssdk`.

1. Update `@zoom/appssdk` in package.json. The form of the version string sets the risk: exact `"0.16.26"` is lowest and suits production apps and critical stability, patch `"~0.16.26"` is low and suits most apps, and minor `"^0.16.26"` is medium and suits active development.
2. Run `npm install`.
3. Read the changelog for breaking changes. It is the releases page of the zoom/appssdk repository on GitHub: https://github.com/zoom/appssdk/releases.
4. Test all of the app's capabilities in the Zoom client.
5. Confirm that `getSupportedJsApis()`, the SDK call that reports which APIs the client supports, includes the APIs that the app uses.
6. Test in both contexts, the meeting and the main client.
7. Test that the browser preview fallback still works.
8. Update the `version` parameter in `config()` if needed.

The last step is conditional, and it concerns a different number from the first step:

```javascript
await zoomSdk.config({
  capabilities: [...],
  version: '0.16'  // API version, not NPM package version
});
```

The string in package.json selects the NPM package, whereas `version` tells Zoom which SDK API version the app expects. Zoom is helped in maintaining backward compatibility by that declaration, and the plugin's migration guide says to use the latest supported version.